**Architecture memo: a game-master agent without prefill**

Our text adventure uses Claude Sonnet 5.6 on the Claude API as narrator, and sessions run for hundreds of turns. The prototype relied on prefills, partial assistant messages that Claude continues, which Claude 4.6 and later models no longer accept on the last assistant turn. This memo records the replacements.

**Staying in role.** Every so often the prototype began Claude's reply with a recap of the narrator's persona and the world state. Refreshing context in this way is called context hydration. In very long conversations, those reminders belong in the user turn, so version one appends them to the player's message. As the agent grows more complex, two other routes are open. We can expose a tool containing the campaign notes, or encourage its use, on a heuristic such as the number of turns elapsed. We can also hydrate during context compaction.

**Sorting player input.** Each message must be labeled as combat, dialogue or exploration. Two mechanisms fit: a tool whose enum field holds those three labels, or structured outputs, the feature built to make Claude's responses follow a schema we supply. We chose the tool. Tool calling also keeps introductory chatter out of the result.

**Saving the game.** The save file is JSON that a prefill used to force. Structured outputs takes over here, since it replaces prefill for formats such as JSON or YAML and suppresses preambles too.

**Failed saves.** The prototype continued truncated save files from where they stopped. That was incomplete-response handling, and saves happen in the background with no UX penalty for a second attempt, so the service now retries the request.